Marisol runs operations for a small catering company, and her month-end routine eats two full days. She tidies a shared folder, reads supplier notes, builds a summary document, and checks sales numbers. She has been pasting pieces into a chat window one question at a time and wants to hand over whole jobs instead.

Claude Cowork fits this. It is designed for complex, multi-step work that benefits from file access and extended execution time, including file and document management, research and analysis, document creation, and data analysis. Cowork is available on paid plans: Pro, Max, Ultra, Team, and Enterprise. Marisol finds the message box, selects "Cowork," and describes the outcome she wants. If her message box shows no "Chat" and "Cowork" options, she has the new Claude experience, which combines the two. Multi-step tasks use more of her usage than quick questions.